`attachVideo` in the Zoom Video SDK for Web takes a user ID and a quality value, attaches that user's video and returns an element. The Zoom plugin's architecture guide passes `VideoQuality.Video_360P` as the quality. Its counterpart, `detachVideo`, takes only the user ID and detaches the video. Both are awaited methods of the media stream, which `client.getMediaStream()` provides after `join()` completes.

```javascript
// Attach/detach video
const element = await stream.attachVideo(userId, VideoQuality.Video_360P);
await stream.detachVideo(userId);
```